**Worked example: checking a draft plan on energy transfer**

Consider a draft teacher plan for a lesson on energy transfer, written for a state other than Texas. The yardstick is `plugin/skills/k12-lesson-differentiation/references/science.md` in the GitHub repository anthropics/k12-teacher-skills, which the `k12-lesson-differentiation` skill loads for science. All eight of its rules apply to every differentiated lesson; this check covers parts of three.

The draft repeats Launch Phenomenon, Sensemaking Discussion and Synthesis once per tier. Rule R1 wants one phase-organized document, usable instead of or alongside the original lesson, with those whole-class phases written once. Stacked labeled blocks for the three tiers belong in Investigation and the explanation/CER (claim and evidence) task.

Next, the lesson foregrounds "Constructing Explanations," yet the Below tier constructs none. That breaks Rule R2: every tier addresses the original Performance Expectation (PE), and outside Texas the same practice (SEP), crosscutting concept (CCC) and disciplinary core idea (DCI) are non-negotiable in all tiers, including the hard cases.

The draft also says, "Below-level gets an easier version of the investigation," which Rule R3 marks as wrong. The repair starts from the PE's DCI code, since NGSS progressions revisit each core idea at K–2, 3–5, 6–8 and 9–12 with increasing sophistication. The approved wording is "Below-level uses [prior grade band's model of energy transfer]; students apply that representation to explain the new phenomenon." That model is listed as the prerequisite in the Three-Dimensional Map, and it is typically a within- or adjacent-band dependency rather than a cascading cross-grade chain.

Finally, the draft smooths over the clash between what Below students expected and what they saw. R3 makes that sensemaking conflict non-negotiable, so the revision adds "I thought ____ but I observed ____. Now I think ____."